Reading his agent's console output, a developer on a finance team sees a longer label than the one he gave his function, and he wonders which spelling belongs in the configuration. The Python Claude Agent SDK names tools from a server registered in the `mcp_servers` option with the pattern `mcp__<server name>__<tool name>`, with double underscores between the parts. His tool `get_company_financials`, on a server registered under the key `"research"`, becomes `mcp__research__get_company_financials`. That full form goes into `allowed_tools` in `ClaudeAgentOptions`:

```python
mcp_servers={"research": research_server},
allowed_tools=["mcp__research__get_company_financials"],
```

In this code `research_server` is the tool bundle made by `create_sdk_mcp_server()`. The same full name shows up in tool calls, as in this console line from Anthropic's agent-sdk-workshop guided demo:

```
→ calling mcp__research__get_company_financials(company='Tinplate Merchant Systems')
```